# Prompt Review: Asking Claude Good Questions with the Benevity Connector

The Benevity connector, available on paid Claude plans, lets Claude search a database of nonprofits by cause, by location, or by keyword. The review below looks at three example prompts and one common doubt.

**Prompt A**

```
Find nonprofits working on ocean conservation in the Pacific Northwest
```

This is interest-based discovery. It pairs a cause, ocean conservation, with a region, drawing on two of the three ways the connector can search. It fits a person who knows what they care about but has no organization in mind.

**Prompt B**

```
What community organizations serve homeless populations in Denver?
```

Here the aim is local charity research. The place is a single city, and the cause is expressed as the population being served.

**Prompt C**

```
Tell me about the mission and programs of [organization name]
```

Unlike A and B, this one starts from a known organization, whose name replaces the bracketed placeholder. It is meant for pre-donation research, when someone wants to understand a nonprofit's mission and programs before giving. The gift itself is made on the nonprofit's website, because the connector handles research only.

**Reviewer's question: do prompts have to stay local?**

They do not. Both A and B happen to name specific places, but Benevity's database holds nonprofit organizations from around the world. Keyword search through the connector reaches international organizations as well as local ones.